**NVIDIA FLARE (Claude plugin)**

NVIDIA FLARE is a plugin listed in the Claude marketplace on claude.com, at claude.com/marketplace/plugins/nvidia-flare. It provides NVIDIA FLARE skills, whose descriptions write the name as NVFLARE. According to its listing, the skills cover federated learning conversion, job diagnosis, federated statistics, and Auto-FL optimization and reporting. The listing page carries an "Add to Claude" link.